Opening Claude shows an empty box that accepts almost anything, which can leave a new user unsure what to say. The same person may also have heard of connectors, artifacts, projects and skills without knowing what they are or what they do. Anthropic's course Claude 101, hosted on Claude Academy, is meant to help answer both kinds of question.